Per-message effort is the form of the Claude API's effort control that changes thinking and tool-call depth between user turns without losing the cached prefix. That sets it apart from changing top-level effort mid-session, which invalidates the cache. It works only where it is accepted. The lever suits workloads whose effort sweep (a comparison of levels on the same sample requests) gave a mixed curve, with some tasks flipping between levels. Routine turns then use the lower setting, and effort rises just for the turns that demand it.